**When `inference_geo` can be set**

`inference_geo`, the pin on the geography that serves model requests in Claude Managed Agents, can be decided in two places. One is the agent, in its `model` object. The other is session creation, where a `model` override can set or clear the pin for that one session. After creation the pin is fixed for the session's lifetime and cannot change mid-session. An override `model` object that sets it:

```json
{"id": "claude-opus-5-6", "inference_geo": "us"}
```